**`Bash(*)` in Claude Code permission rules**

`Bash(*)` is equivalent to the bare rule `Bash`: each matches all Bash commands in Claude Code. When either form is used as a deny rule, the Bash tool is removed from Claude's context. The settings below therefore have the same effect as a deny list containing `"Bash"`.

```json
{
  "permissions": {
    "deny": ["Bash(*)"]
  }
}
```